**I thought `/review` in Claude Code ran the big multi-agent review of a pull request. Now it finishes quickly with one pass. Did something break?**

Nothing broke. Claude Code 2.1.202, released July 6, 2026, changed `/review <pr>` back to a fast single-pass review. That release pointed to `/code-review` as the command for the multi-agent review, which takes an effort level and a pull request number:

```
/review <pr>
/code-review <level> <pr#>
```

Pick the first form when you want a quick look at a pull request. Pick the second when you want several agents to review it, and replace `<level>` with the effort level you choose and `<pr#>` with the pull request number.